Tool definitions and the system prompt get cached along with a conversation turn even when only that turn carries the `cache_control` marker in a Claude Messages API request. The reason is ordering: `tools` precede `system`, which precedes `messages`, and everything up to and including the marked block counts. If no recent query has cached that stretch, the full prompt is processed, and the stretch is saved when the response begins. This leading stretch is the prefix that prompt caching covers.